# Timeline: one participant's paperwork and data

This sequence follows a participant through the consent and privacy provisions that the clinical-trial-protocol skill (Anthropic's anthropics/life-sciences repository) drafts for protocol Sections 10.1 and 10.3.

**Before any study-specific procedure.** The principal investigator, or a designee who is qualified and trained, explains the study aloud and hands over a written informed consent form (ICF). The wording is in the participant's native language, free of jargon, at an 8th grade reading level. A minor under 18 would be given an assent instead of the adult ICF.

**During the review period.** The participant has time to consider, at least 24 hours if possible. Questions are answered, with emphasis on voluntary participation and withdrawal rights. Separate optional consents address genetic research and future use of specimens or data.

**At signing.** Both the person obtaining consent and the participant (or a legally authorized representative) sign and date the form. The study keeps the original, the participant takes a copy, and the medical record documents the consent.

**On entry to the database.** The participant is identified by a unique subject number such as "001-001". Names, addresses and medical record numbers stay out, and age is recorded in place of date of birth. The site master log, which links the subject ID to identifying information, is kept separately in a locked location.

**While data are stored.** Electronic data are held on encrypted, password-protected servers, and physical records in locked filing cabinets.

**When data go to the sponsor.** Transmission is encrypted, and routine transfers include no Protected Health Information (PHI).